The "two strikes" rule governs when to add a note to `CLAUDE.md`, the file that Claude Code prepends to every turn. Under this rule, a note goes in only the second time Claude has to be corrected on the same thing. A first-time issue is usually a one-off and does not earn a line. The best moment to make the edit is right after the session in which the second correction happened, when the fix is fresh and takes a minute to write down.